A bookkeeper in Chicago is documenting which company details Claude can look up through its accounting connection, such as basic information about a business and its financial year. He searches the tool list for "organization" and finds nothing.

The reason is spelling. The Xero plugin for Claude uses the British form "organisation", with an s, in its tool names. The three tools are:

```
get_organisation_info
get_organisation_financial_year
get_connected_organisations
```

Searching for "organisation" turns up all three on the plugin's Claude marketplace listing. In his documentation he should copy these identifiers exactly as written. A form like `get_organization_info`, with a z, does not appear among the plugin's 20 listed tools.